Limited trust in a forward proxy that intercepts TLS narrows the options for an MCP tunnel in Claude Enterprise. Unless you trust the proxy with the setup token and the connect token together, don't let it inspect all connections. The alternative leaves it only the setup component's requests and setup token. You exempt two hostnames, and you accept that Tenant Restrictions won't cover those connections, which lack the Tenant Restrictions header. This alternative is called "Exempt the tunnel client," and it keeps the connect token out of the proxy's view.